**Q: I usually keep about 2,000 variable genes for scVI. Is that a sensible number?**

Yes. According to the data preparation reference in the scvi-tools skill of Anthropic's Bio-Research plugin, scvi-tools works best with 1,500–5,000 highly variable genes (HVGs), so 2,000 falls inside that range. It is also the number that the reference's own examples use, passing `n_top_genes=2000` to `sc.pp.highly_variable_genes`. Once the genes are flagged in `adata.var['highly_variable']`, the reference subsets the AnnData object to them and prints the new shape:

```python
adata = adata[:, adata.var['highly_variable']].copy()
print(f"After HVG selection: {adata.shape}")
```